# Troubleshooting Claude plugins

These entries cover adding and using plugins (packages of skills, MCP connectors, and commands and agents) in claude.ai and the Claude desktop app.

## The sidebar has no Plugins item

If the sidebar shows **Customize**, select it and then **Plugins**. Otherwise, open **Settings > Plugins**, scroll to the bottom, and select **Find and add more plugins**. An account with no plugins yet uses the **Plugins** link there instead. The direct address is claude.ai/customize/plugins, and every way of adding a plugin to your account begins on that page. Plugins you already added are at claude.ai/customize/plugins/yours.

## Add marketplace reports missing access to a GitHub repository

A marketplace is a Git repository that contains plugins. A private GitHub repository needs two things: your GitHub account connected, and the Claude GitHub App given access to that repository. When access is missing, the dialog says so and shows **Connect GitHub** or **Install the Claude GitHub App**.

## The marketplace is hosted outside github.com

Check the host and the visibility. For a marketplace you add yourself, GitHub and GitHub Enterprise repositories work. GitLab and Bitbucket repositories work when they are public. Plugins that your organization distributes from its own repositories arrive through organization settings instead.

## A plugin's agents or hooks do nothing in chat

This is expected: chat skips agents and hooks. The exception is a conversation with the unified Claude experience, which combines chat and Cowork. Agents and hooks can run commands on your computer when Claude Code runs there, and in Cowork sessions on your computer.